To keep a dated record of what happens on a matter, Anthropic's corporate-legal plugin (claude-for-legal repository) gives every matter folder a log described as "Append-only event log. Most recent at top." The first entry is dated and titled "Matter opened". It states that intake was completed, gives the slug (the matter's folder name), shows the status as active, and adds whatever early context deserves keeping that `matter.md` does not already hold. The matter-workspace skill names this file `history.md`.